**Could someone show a full `Sessions.Create` call with async tools on and a spending limit?** I'm fairly new to Claude Managed Agents in C#. The agent and environment exist already, and my manager gave me $25 for the experiment.

Both settings belong in the beta call that creates the session:

```csharp
using Anthropic.Models.Beta.Sessions;

var session = await client.Beta.Sessions.Create(new()
{
    Agent = agent.ID,
    EnvironmentID = environment.ID,
    AsyncTools = new BetaManagedAgentsSessionAsyncToolsEnabledParams(),
    Budget = new() { MaxListCost = new() { Amount = "2500", Currency = "USD" } },
});
```

`AsyncTools` enables async tools for the session, and `Budget` carries the limit. Two details matter for the budget. `Amount` is in cents, so "2500" is your $25.00. A budget also can't be added after the session is created, so include it in this call.